**`--list-stored-auth` and `--relogin` (MCP Inspector CLI)**

`--list-stored-auth` shows what OAuth state the MCP Inspector has on disk: it prints `{ oauthStatePath, storedServerUrls }` and exits without connecting. `--relogin` discards the stored OAuth for the server URL, revokes the grant at the authorization server (skipped with `--no-revoke`), and starts the login over. It works for HTTP/SSE servers only.

```bash
mcp-inspector --cli --list-stored-auth

mcp-inspector --cli --transport http --server-url https://api.example/mcp \
  --relogin --method tools/list
```